`us-east-1` is the AWS region that Anthropic recommends, out of those supported, when the bucket lives on Amazon S3. Google Cloud Storage is the alternative, provided that the region is a supported one. On the AWS side, a company whose resource control policies (RCPs) deny outside accounts should ask for an exception covering Anthropic's AWS account early on. These are the bucket location choices for Enterprise Frontier Safeguards (EFS), a beta on Claude Platform.